Skills and versions are the two resource levels of the Claude Platform Skills API. The upper level is the skill, reached through `/v1/skills` for the collection and `/v1/skills/{id}` for one skill. The lower level is the version, nested under its skill:

```text
/v1/skills
/v1/skills/{id}
/v1/skills/{id}/versions
/v1/skills/{id}/versions/{version}
```

The third path is the collection of one skill's versions, and the fourth is a single version. Every version path begins with the path of the skill that owns it.